**The `prompt` attribute in Claude Code telemetry**

`prompt` is the attribute of Claude Code's `claude_code.user_prompt` OpenTelemetry event that holds the content of the submitted prompt. Claude Code redacts it by default, so enabling telemetry and a logs exporter does not export the text. Set `OTEL_LOG_USER_PROMPTS=1` before starting Claude Code to include it. While `OTEL_LOG_ASSISTANT_RESPONSES` is unset, the same variable also turns on export of assistant response text.

```bash
export OTEL_LOG_USER_PROMPTS=1
claude
```